**Charts and multiple-choice prompts in a Claude Desktop on 3P chat**

Network reach is narrow for the charts, diagrams and question forms that Claude draws in Chat in Claude Desktop on third-party (3P). A drawing's frame is limited to a handful of public library sites at most, and any site that `allowedEgressHosts` does not permit stays out of reach. A user's click in a drawing may still open a web link. When Claude wants clarification, it can offer the user a set of choices, which it does through the `AskUserQuestion` tool.